**An end customer closes their account: handling the Claude API user profile**

When an end customer closes their account, an application built on the Claude API can delete the user profile it holds for that customer. The cleanup has two steps in a fixed sequence: cease sending the profile's `uprof_` ID, and only then remove the profile. The removal step is the Delete User Profile operation, called as `DELETE /v1/user_profiles/{user_profile_id}`.